**Q: Once my user clicks Approve, can I skip straight to the tool result?**

Our Claude Managed Agents TypeScript app shows a dialog when an `agent.custom_tool_use` event has `evaluated_permission: "ask"`. I figured sending the result implies approval.

**A:** Send the decision explicitly, and send it first. The `user.tool_confirmation` goes out for either answer. The tool runs, and its `user.custom_tool_result` follows, only after an approval. You write `approvedByUser` and `callTool` yourself:

```typescript
const approved = await approvedByUser(event.name, event.input);
await client.beta.sessions.events.send(session.id, {
  events: [
    {
      type: "user.tool_confirmation",
      tool_use_id: event.id,
      result: approved ? "allow" : "deny",
    },
  ],
});
if (approved) {
  await client.beta.sessions.events.send(session.id, {
    events: [
      {
        type: "user.custom_tool_result",
        custom_tool_use_id: event.id,
        content: [{ type: "text", text: await callTool(event.name, event.input) }],
      },
    ],
  });
}
```

When nobody is watching the run, answer `deny`.